**One network control for browser, app, API key and OAuth access to Claude**

People on a company network reach Claude in several ways. Some open claude.ai in a browser, others use the desktop or another app, and developers authenticate with an API key or an OAuth token. All four routes are supported by Tenant Restrictions, the feature that lets Enterprise plans and Console organizations allow only approved organizational accounts on their network.